Wen installed Claude Code in her terminal and also works with it through the VS Code extension. After a 400 with the code `claude_code_version_too_old` appeared in the editor, she ran `claude update` in the terminal, yet the editor kept failing.

The Claude API checks the version reported by the Claude Code binary that made the request. In Wen's case that binary is the one the VS Code extension bundles, so the extension is what she needs to update. Outside a self-hosted environment, the origin of the binary decides the step:

- A Claude Code you installed: run `claude update`.
- The Claude desktop app: update the app.
- The binary the VS Code extension bundles: update the extension.

Once the right binary is current, Wen starts a new session.